Why would a session be refused over an agent that never runs? Sofia's podcast-free, text-only cookbook editor on Claude Managed Agents has a main agent listing two predefined agents, one for proofreading and one for indexing. Indexing is needed only when a book is finished, yet every create that asks for work to continue during tool calls returns a 400 with `async_tools_unsupported`.

When a session is created with `async_tools` set to `{"type": "enabled"}`, the API checks model support in two places. It looks at the agent's model as it stands after any overrides, and at the model of each predefined agent that the agent lists, even one the session never starts. An unsupported model on the idle indexing agent is enough to fail the create. An advisor's model isn't checked.

Sofia should review all those models, and meanwhile create the session again without the field and tell the user.